Martin writes the onboarding guide for a server his company sells. Customers ask why its instruction packs load in Claude Code for some organizations and stay missing for others on the same version, and he wants an accurate troubleshooting note.

The packs are MCP skills, served over the Model Context Protocol, and an organization's compliance settings affect support. Martin's note lists the cases. Organizations with HIPAA enabled don't have MCP skill support. Organizations with zero data retention don't have it in cloud sessions. In some other organizations, including those with customer-managed encryption keys, connector skills aren't supported in Desktop app sessions or cloud sessions.

He adds a separate line for customers who run Claude Code on a cloud provider such as Amazon Bedrock. For them, their administrator decides instead, and skills stay off until the administrator turns them on.